One week of autonomous agent work produced the entire skeleton of a trading application, after which people, helped by agents, took it over. From May until launch in July, three engineers working with Claude made thousands of commits on it. At the time of Anthropic's case study, usage had risen each month since release. The application was etoro Edge, the desktop workspace etoro built for active traders.